Enterprise Frontier Safeguards (EFS), in beta for platforms serving end customers on Claude models on Google Cloud (Google managed), has two restrictions involving protected health information (PHI) and Business Associate Agreements (BAAs). First, EFS must not be used for traffic that includes PHI, and a BAA with your cloud provider doesn't change that. Second, when your company has a BAA with Anthropic, EFS is not currently available for your organization on this platform.